"Permissions" is the menu item for changing or taking back what an artifact installed with Claude Desktop's beta Install as app feature may do. On macOS, click the open app's name in the menu bar. On Windows, right-click its title bar or press Alt+Space. In Claude Desktop, go to File > Apps and select the app while it's open. "Report Artifact" is in the same menu when available. Save work before turning off full access, because the app can reload or close. Doing so stops programs the app started, except any that separated themselves from it, and doesn't undo earlier changes.